**Q: A few colleagues had to reconnect their connectors after updating Claude Desktop, but I didn't. We're all on the same Claude apps gateway. Why only them?**

This was a known effect of the Claude Desktop v5.11492.0 update (2026-11-12), listed among the changes for third-party deployments. Some people who used connectors on a Claude apps gateway needed to reconnect them once after the update.

It could happen in two situations: on a computer login that several people share, or on a login that had used another sign-in method before the gateway. Check whether your colleagues' logins fit either description and yours doesn't. The remedy was for each affected person to reconnect their connectors one time.